For a Maven build to call Claude in Microsoft Foundry from Java, one Anthropic dependency is not enough. Applications using Microsoft Entra ID authentication also include `com.azure:azure-identity`, the Azure Identity library, at whatever version is latest on Maven Central. The two Anthropic entries, shown at version 3.27.0 as in Anthropic's example, are `anthropic-java` and the Foundry-specific `anthropic-java-foundry`:

```xml
<dependency>
    <groupId>com.anthropic</groupId>
    <artifactId>anthropic-java</artifactId>
    <version>3.27.0</version>
</dependency>
<dependency>
    <groupId>com.anthropic</groupId>
    <artifactId>anthropic-java-foundry</artifactId>
    <version>3.27.0</version>
</dependency>
```